**Skipping the login-method picker for a cloud gateway**

An administrator may want Claude Code's `/login` to open directly on the Cloud gateway screen, without offering a choice of login methods. One key in a managed source on the machine, meaning settings the organization deploys there, is enough to remove the picker: either `forceLoginMethod` with the value `"gateway"`, or `forceLoginGatewayUrl`. For the screen to connect, deploy the pair, since the screen has no URL field and takes its address from `forceLoginGatewayUrl`.

```json
{
  "forceLoginGatewayUrl": "https://claude-gateway.example.com",
  "forceLoginMethod": "gateway"
}
```